**Where an ended batch's results are located**

The address `https://api.anthropic.com/v1/messages/batches/{batch_id}/results` points to the output of a finished batch in the Message Batches API. In the Claude Cookbook's October 8, 2024 tutorial, the batch `msgbatch_01GgqTz9XzriGNHzTSGZsJJ8` reported `https://api.anthropic.com/v1/messages/batches/msgbatch_01GgqTz9XzriGNHzTSGZsJJ8/results` once its `processing_status` was `'ended'`. The batch object returned by `client.beta.messages.batches.retrieve()` in the Anthropic Python SDK stores this address in `results_url`, which stays `None` until the batch ends.